**`required` compared with `auto_install`**

`required` and `auto_install` are two of the four `installation_preference` values for an organization-owned plugin in the Claude Enterprise Plugins API. Both put the plugin in place for members. They differ on removal: members cannot remove a `required` plugin, and they can remove an `auto_install` one. The remaining values install nothing up front. `available` lets a member install the plugin on request, and `not_available` hides it.